`ToolAnnotations` is the type of `extras.annotations` in `tool()`, the TypeScript Agent SDK function that defines MCP tools. It is defined in `@modelcontextprotocol/sdk/types.js` and has five fields: `title`, `readOnlyHint`, `destructiveHint`, `idempotentHint` and `openWorldHint`. Every field is an optional hint, and clients should not rely on these fields for security decisions.

```typescript
// Last argument of tool()
{ annotations: { readOnlyHint: true, openWorldHint: true } }
```